# Worked example: default shortcuts through one Claude Code session

Priya runs Claude Code v2.1.345 with fullscreen rendering and has not changed any keybindings. She wants to repeat a refactoring request she typed earlier.

**Finding the prompt.** She presses `Ctrl+R`, and because she is in fullscreen rendering a search dialog opens. `Ctrl+S` triggers `historySearch:cycleScope`, which cycles the scope among session, project and everywhere and works only in this rendering mode. With the right match highlighted, she presses `Tab`, which places it in the prompt input. `Enter` would have done the same, and `Esc` would have cancelled.

**Editing it.** An autocomplete menu opens as she types, so the `Autocomplete` context applies. Down (`autocomplete:next`) moves one suggestion too far, Up (`autocomplete:previous`) moves back, and Tab (`autocomplete:accept`) accepts the suggestion. Had she wanted none, Escape (`autocomplete:dismiss`) would have closed the menu.

**Approving a file action.** A file permission prompt appears, and she has a comment field open on it. Her first Shift+Tab runs `confirm:cycleMode` from the `Confirmation` context and closes that field. With no field open, the next Shift+Tab selects the option allowing the action for the rest of the session, which this prompt happens to offer.

**Handling a blocked command.** Later a `Blocked by auto mode` prompt shows a command along with an `allow for this session` option. She presses Ctrl+X Y, the default for `permissionPrompt:allowBlocked`, which allows the command by choosing that option. It would likewise choose `always allow` on a prompt offering it. The action requires v2.1.345 or later, and moving it to another key would take the `PermissionPrompt` context with Ctrl or Alt on the first key.